"Make your rollout decisions" is the heading under which Claude Academy offers admins a self-paced course about deploying Claude Enterprise. The course covers the five decisions that shape a Claude Enterprise rollout. It also teaches how to record those decisions in a rollout plan. Admins can start it from the "Set up and govern Claude" page, where it appears among the starting resources.